# Beta headers in the late October 2026 Claude Platform releases

Three organization-level Claude APIs arrived in beta between October 20 and October 29, 2026. Each came with a beta header, a dated string that a request sends to use that beta, and each had its own audience.

| Released | API | Beta header | Path |
|---|---|---|---|
| October 20, 2026 | Organization webhooks (Admin API) | `webhooks-2026-10-07` | `/v1/organizations/webhooks` |
| October 23, 2026 | Claude Tag API | `experimental-claude-tag-2026-10-21` | `/v1/organizations/claude_tag/` |
| October 29, 2026 | Usage and Cost Analytics API | `analytics-usage-cost-2026-08-24` | `/v1/organizations/analytics/usage` and `/v1/organizations/analytics/cost` |

In every row the date inside the header is earlier than the release date, so a header cannot be derived from the day of the launch.

The header was only one condition of use. Organization webhooks also needed access, requested through the Anthropic account team. Their endpoints registered webhook endpoints for two event types: Anthropic restricting or banning one of the organization's user profiles (which identify end customers), and that restriction or ban ending.

For the Claude Tag API, the condition was the kind of organization. Claude Enterprise organizations could use it, and Claude Platform (Claude Console) organizations could not. It read and changed Claude Tag settings on Slack channels and Slack workspaces, showed the settings in effect in a channel along with the origin of each, and attached Access bundles.

The Usage and Cost Analytics API covered both kinds, reporting token usage and cost for Claude Console and Claude Enterprise organizations. Results could be filtered and grouped by dimensions such as model, workspace, API key, and the user or service account behind each request.

One feature moved the other way in the same period: inference hooks left beta for Claude Enterprise organizations on October 20, 2026.